**Question:** Our Claude agent eval writes the conversation to disk but drops tool output and whatever the judge saw. Seems like enough to me. Is it?

**Answer:** It leaves out pieces you will need. Save the full trajectory for every (case, rep) pair, where a rep is one repeated trial of a case. The full trajectory consists of:

- every message
- every tool call and the result it returned
- every error
- the grader's own inputs and outputs

The grader's side belongs in the record because a bad score can originate in the scoring as well as in the agent. Of all the habits that make an eval debuggable, keeping these complete per-case records has the highest leverage.